A verdict on a latency change can exist before the eval has been run on that change. In a measured search on a Claude API workload, the options table may already show a lever (a candidate latency change) as kept, as dropped or as can't tell while its meeting with the eval is still ahead. Calling the diff *measured* at that stage would be wrong, even for a kept change, and *proposed* is reserved for levers not tried. Until the eval has seen the change, its diff is tagged *quality not checked*.